**Creating and listing federation issuers with the Claude API**

To add a new federation issuer for workload identity federation, or to see the existing issuers, a Claude API caller first needs an `org:admin` OAuth access token; Admin API keys will not work. Only the HTTP method separates the two tasks. Creating an issuer is done with `POST /v1/organizations/federation_issuers`, named Create Federation Issuer. Listing is done with `GET /v1/organizations/federation_issuers`, named List Federation Issuers.